The README of `browser-use-demo`, Anthropic's browser automation quickstart for Claude, says that browser automation poses unique risks that are distinct from those of standard API features or chat interfaces, and that the risks are heightened when the tool interacts with the internet. Among the precautions it suggests are running the browser in an isolated virtual machine or container with minimal privileges to prevent direct system attacks or accidents, keeping sensitive data such as account login information away from the model to prevent information theft, and considering an allowlist of domains to reduce exposure to malicious content.